Zero data retention (ZDR) is something a platform's end customers may apply for from a Verification Portal enrollment link, when Anthropic has told the platform that this is how they apply. ZDR comes with its own conditions and its own status field. A platform on Claude Platform that uses user profiles should confirm that an applicant's data retention exemption is `active` first, and give that end customer ZDR only after the check.